A pub-quiz question generator has a four-day hole in its activity history, and the developer traces it to a setting that was off from Thursday to Sunday. He wants to know how much of the gap can be filled.

The setting was the Compliance API on Claude Platform, and the answer has two parts. Access Transparency events, the `anthropic_access` records of someone at Anthropic viewing your data, survive. Anthropic continues to record them while the Compliance API is off, and they become readable in the Activity Feed once it is on again. He can re-enable it and read those four days' events.

The organization's other activity is gone. It isn't recorded while the Compliance API is off, and it can't be recovered afterward.